Priya, a backend engineer, wants a bot that lives in her team's Zoom chat. It will run on a server with no person clicking through it, so when Zoom asks what kind of app she is making, the server-oriented option looks like the obvious pick.

That choice would fail. The Team Chat setup guide in the Zoom plugin, from Anthropic's knowledge-work-plugins repository, marks this as critical: do not select Server-to-Server OAuth. According to the guide, Server-to-Server OAuth apps do not support the Team Chat or Chatbot features, and only General App (OAuth) supports chatbots and Team Chat integrations.

To create the app correctly, Priya goes to the Zoom App Marketplace at marketplace.zoom.us, clicks **Develop** → **Build App**, and selects **General App** (OAuth) as the app type.